**Q: My Claude Code `spawn-runner` hook uses `set -u` and crashes on some requests. Aren't all the variables always defined?**

Three can be unset in self-hosted environments (public beta, Team and Enterprise plans):

- `CLAUDE_RUNNER_META_<LABEL>` holds the session's value for a label named with `--hook-label`.
- `CLAUDE_RUNNER_CLIENT_PLATFORM` names the creating surface, such as `web_claude_ai`, `desktop_app`, `ios` or `scheduled_trigger`. It is unset for pre-warming requests and unrecorded or unrecognized surfaces.
- `CLAUDE_RUNNER_SPAWN_REASON` says why Anthropic sent the request, such as `runner_lost` or `resumed`. It is unset without a well-formed reason and requires Claude Code v2.1.318 or later on the orchestrator.

Read each with a default:

```bash
size="${CLAUDE_RUNNER_META_SIZE:-}"
platform="${CLAUDE_RUNNER_CLIENT_PLATFORM:-}"
reason="${CLAUDE_RUNNER_SPAWN_REASON:-}"
```